**A model switch refused before any request goes out**

When Claude Code is asked to change models and the supplied string is unusable as a model, it declines the change without contacting the API, and the session carries on with the model it already had. The request might come from a device linked through Remote Control, from the Desktop app or another app that runs the Claude Code CLI, or from the Agent SDK's `setModel()` method. The refusal is reported in this form:

```text
Model "Sonnet5" is not a recognized model id. Did you mean 'claude-sonnet-5'?
```